**Keeping pilot users' old sessions after setting an organization ID**

A systems administrator piloted Claude Desktop as a third-party (3P) deployment before configuring an organization ID. Now that the ID is going out, she wants the pilot sessions on each laptop brought into the organization's session store without visiting every desk.

The beta setting `claudeAiImport.automatic3pImport`, added for 3P deployments in Claude Desktop v1.44121.1 (2026-09-02), does this. She sets it to `true` and makes sure `deploymentOrganizationUuid` is set, because both conditions are required. The app then copies the computer's earlier third-party sessions, the ones stored before an organization ID was configured, into that organization's session store.

The copy runs once per device, in the background, and independently of `claudeAiImport.enabled`. If someone quits the app partway through, the copy resumes on the next launch.